**Memo to the team: where `medium` effort can cut our token spend**

We run four Claude models through the Claude API, and the effort parameter (`output_config.effort`) controls how many tokens each one spends. Here is what stepping down to `medium` means for each service.

**Code generator, Claude Sonnet 4.6.** This service sends no effort value, so it runs at the default, `high`. The recommended level for this model is `medium`, its best mix of speed, cost and performance, and a fit for code generation, agentic coding and tool-heavy workflows. We should set it explicitly, which also guards against unexpected latency. The model's other levels are `low` for high-volume or latency-sensitive chat and non-coding work, `high` for complex reasoning where quality comes before speed or cost, and `max` for top capability without limits on token spending.

**Analysis service, Claude Sonnet 5.** The default is `high` here too, on both the Claude API and Claude Code. `medium` is the cost-saving step below it and is comparable to Claude Sonnet 4.6 at `high`.

**Pilot, Claude Sonnet 5.5.** It also defaults to `high` on the Claude API, but results from Claude Sonnet 5 do not transfer. The levels were calibrated differently, so a given level name produces a different amount of thinking. This service needs a new effort sweep on our evals.

**Report writer, Claude Opus 4.7.** `medium` gives good results at reduced cost for an average workflow, while `high` is often the best balance of quality and token efficiency for advanced cases. The current `max` setting should go. It is meant for frontier problems, adds significant cost for small gains on most workloads, and can lead to overthinking on some structured-output or less intelligence-sensitive tasks.